A development director at a small food bank spends much of her week looking for funding opportunities, weighing which ones are worth an application, and keeping track of those already underway. She already works in Claude and wants to know whether grant work can happen there too.

The Claude marketplace lists an integration aimed at this kind of work: Instrumentl, an integration for nonprofits, found at claude.com/marketplace/plugins/instrumentl. Its tagline is "Find, evaluate, and manage your grants." According to the listing, it makes Instrumentl a native part of the user's AI workflow, and it is described there as "an intelligent partner that helps you find, win, and manage grants faster, directly in Claude." Those words are the listing's own description of the product. To get started, she opens the Instrumentl page and selects the "Add to Claude" link, which opens in a new tab.